**Question:** New to this. I'm writing the custom MCP client class from the Claude Academy course on Claude with Google Cloud's Vertex AI. What's the core it has to do so my command-line app can use tools with Claude?

**Answer:** Two functions are essential in that Python example of a Model Context Protocol (MCP) client: `list_tools` and `call_tool`. The first, `list_tools`, gets all available tools from the MCP server. The second, `call_tool`, executes one specific tool on the server. They match the two points at which the application's command-line interface (CLI) code relies on the client while interacting with Claude: it lists the tools so they can be sent to Claude, and it calls a tool after Claude decides to use one.